**`@Claude connect` after a Claude Tag disconnect**

`@Claude connect` lets a workspace admin pair a disconnected Slack workspace again, to the same Claude organization or a different one, because the Slack app stays installed after a Claude Tag disconnect. If the workspace's data is meant to be deleted, wait a few minutes before pairing to the same organization: a new pairing that arrives while the deletion is still starting can cancel it. Once the deletion has run, the new pairing starts without the deleted data.